The founder of a community forum uses Claude Platform to summarize long threads, with the workspace encrypted under his own key. He has heard that Anthropic can keep some records outside that key for legal reasons or because of serious danger, and he wants concrete examples of what those phrases cover.

For customers using customer-managed encryption keys (CMEK), an example of the legal case is material reported to NCMEC under 18 U.S.C. § 2258A. Where Anthropic is required by law to retain records, it may preserve them under Anthropic-managed encryption.

Examples of the second case, exigent risk of serious harm, are CBRNE weapons development, offensive cyberattacks and imminent threats of violence. A third case also exists: violations of Section D.4 of Anthropic's Commercial Terms of Service, or equivalent terms in another applicable agreement between the customer and Anthropic.